The `/events/stream` path under a session is where Claude Managed Agents delivers agent output in real time, and it is the primary way to receive that output:

```
GET /v1/sessions/{id}/events/stream
```

Calling it with hand-rolled HTTP code is not the preferred route. The SDK provides `sessions.events.stream()` and `sessions.events.list()`, and those methods should be chosen over custom requests. The stream has no replay, so a client also fetches the session's event list each time it connects and dedupes by event ID.